**Typing the same code twice**

Dev, a contractor, logs in to a client's server with a code from his phone. Connecting through Claude Desktop, he is asked twice, enters the same digits both times, and then finds attachments and previews off. The notice includes "refused the second sign-in".

In a Claude Desktop SSH remote session, where Claude Code runs on the remote host, this wording means that the host refused the sign-in for file transfer. Entering the same one-time code twice is one cause. The features that need SFTP, including previews, file attachments and the Changes pane, are off as a result.

If it happens each time, Dev should use a sign-in method that needs no prompt, such as a key held by the SSH agent. He then quits and reopens Claude Desktop and starts a new session.